**A couple of short lookups on the opening turn**

Two quick calls with brief responses at the start of a conversation leave little to save, and the overhead of a container plus a script can outweigh it. A similar verdict holds when a person must give feedback right away between calls. It also holds when every step waits for Claude to reason about the last result, because no script can bypass that trip through the model. All three are weak fits for programmatic tool calling, the Claude API feature for invoking tools from code, which needs code execution `code_execution_20260120` or newer.